Some tool calls listed in a Claude Managed Agents (beta) session's event history may still be unanswered when your client reconnects. Marking their IDs as seen and moving on to the live stream does not answer them, so the client has to find those pending calls and respond to each. This extra duty applies to sessions that use async tools.